**Worked example: one deadline from entry to completion**

This hypothetical sequence follows a law student using the `/deadlines` skill of the legal-clinic plugin, published in the GitHub repository anthropics/claude-for-legal.

1. **The deadline surfaces.** The student prepares a filing with the plugin's `/draft` skill, and the draft refers to an answer that is due. `/draft` offers to add that deadline. `/client-intake` has a similar role: when intake reveals a timeline urgency, such as an eviction notice date, asylum filing deadline or hearing date, it offers `/deadlines --add` with pre-populated fields.

2. **The student does the math.** Suppose the complaint was served today and local rules make the answer due in 21 days. The skill does not calculate that date. The student applies the rule and logs the result. According to the skill, computing autonomously would create a liability it shouldn't own, and rules vary by jurisdiction and court.

3. **A non-routine date gets a marker.** The skill says it does not catch a due date that contradicts local rules, so a non-routine deadline should be calendared with `[VERIFY: confirm against local rule]`.

4. **The date moves.** If the due date changes, as with a court continuance, the student runs `/deadlines --update [id]`, and a dated inline note preserves the history in the entry.

5. **Warnings wait to be pulled.** The thresholds come from the plugin's `CLAUDE.md` and default to 14, 7, 3 and 1 days. Since the plugin has no scheduled or agent behavior, the student sees them only by invoking `/deadlines`, or `/status`, which routes deadline checks to it.

6. **The answer is filed.** Running `/deadlines --complete [id]` calls for Claude to confirm that the work was really done and filed or submitted. The entry receives `status: completed` and today's `completed_date`, leaves active reports, and stays in `deadlines.yaml`.